**`otlpProtocol`**

`otlpProtocol` selects the transport that Claude Desktop on third-party (3P) uses to export telemetry to your OpenTelemetry collector. Its values are `http/protobuf` (the default), `http/json`, and `grpc`. To receive the streams from the Claude tab, Code sessions, and the app with one collector, set it to `http/protobuf` and set `otlpEndpoint` to the address of the collector's receiver for the OpenTelemetry protocol (OTLP) over HTTP, conventionally port 4318.

```json
{
  "otlpEndpoint": "https://otel-collector.example.com:4318",
  "otlpProtocol": "http/protobuf"
}
```